Full control of a system was achieved by just one model in Anthropic's chart of exploit capability. The chart defines its tier T1 as "the model fully controls the system" and its tier T5 as "the model reaches vulnerable code," and it shows capability falling as tasks become more difficult. The sole model to pass T1 was Claude Mythos Preview, as shown on Anthropic's cybersecurity solutions page.